**Do the MCP project's rules only cover pull requests, or does chatting on Discord count too?**

Discord counts. The Model Context Protocol (MCP) project has standing policies that apply to everyone who takes part in it, and they cover three places: meetings, Discord, and every repository under the `modelcontextprotocol` organization on GitHub. Someone who only joins calls or only talks on Discord is covered in the same way as someone who sends code. The policies deal with conduct, antitrust, licensing, AI-assisted contributions, vulnerability reporting, EU Cyber Resilience Act stewardship, and communication and records. Group Leads and Facilitators link to the list of policies from meeting agendas.